**`cache_control` with and without programmatic tool calling**

`cache_control={"type": "ephemeral"}` turns on prompt caching for each request in the direct-call version of the November 2026 Claude latency cookbook's paginated-tool demo. The programmatic tool calling version, where a model-written script calls the tool, leaves it out: the pages go to the script, so the prompt doesn't grow and there is nothing to cache. In this Python excerpt, `LIST_CLAIMS` is the custom tool and `extra` holds added request parameters.

```python
SCRIPTS = "code_execution_20260120"
tools, extra = [LIST_CLAIMS], {"cache_control": {"type": "ephemeral"}}
if scripted:
    sandbox = {"type": SCRIPTS, "name": "code_execution"}
    tools, extra = [sandbox, LIST_CLAIMS | {"allowed_callers": [SCRIPTS]}], {}
```